A head of research who signs off on analysts' valuation files wants a short list of the faults most worth checking before a model goes out.

Anthropic's dcf-model skill, in the financial-services GitHub repository, gives Claude a top five list of errors for discounted cash flow (DCF) models, each paired with a fix. First, formula row references that are off are prevented by defining all row positions before writing formulas. Second, missing cell comments are avoided by adding them as cells are created, not at the end. Third, simplified sensitivity tables are replaced by filling every cell with a full DCF recalculation formula instead of an approximation. Fourth, wrong scenario block references are caught by making sure IF formulas pull from the correct Bear, Base or Bull block. Fifth, a model with no borders gets professional section borders for a client-ready appearance.